An independent recomputation of a limited partner's capital account, followed by a line-by-line comparison against that LP's statement, needs two things in hand: the generated statement itself and the fund's NAV (net asset value) pack for the same period. The NAV pack arrives through the nav MCP. This is the procedure that Claude is told to follow by the `nav-tieout` skill, part of the statement-auditor agent plugin that Anthropic publishes in its anthropics/financial-services GitHub repository.